After a kickoff call, a nonprofit program manager has housekeeping to do. A new volunteer needs to see the recording, a contractor who left should lose access, the call has a vague name, and notes from one interview sit in a different app entirely.

Claude can do more than read meetings when the Fireflies connector is connected; it can also act on them. It can share a meeting or remove someone's access, move a meeting to a channel, and change its privacy or its title. It can clip a soundbite from a call, and it can bring in a transcript from another app. The manager can ask Claude to share the kickoff call with the volunteer, take away the contractor's access, rename the call and import the outside interview transcript into Fireflies.